**A conversation between two engineers about long chats on the Claude API**

Priya had built a writing assistant on the Claude API and noticed that its requests kept getting larger. She asked her colleague Tomas why old messages didn't simply drop away.

"You may be thinking of chat interfaces," Tomas said. "Something like claude.ai can manage the window on a rolling first in, first out basis. Standard API requests work differently. Previous turns are preserved completely, so each input is the whole history plus the newest user message. The reply then becomes part of the next input."

"And at the end?"

"The context window limit cuts off the output."

Priya wondered why the output was affected at all. Tomas explained that the context window covers all the text the model can reference while it generates a response, and the response itself is part of that text. He called it working memory, and said it shouldn't be confused with the corpus the model was trained on.

"Then I'll choose the biggest window and keep everything," she said.

"A bigger window handles longer and more complex prompts," Tomas answered, "but more context isn't automatically better. Accuracy and recall degrade as the token count climbs. That's known as context rot. Deciding what belongs in context is as important as having the space."

She asked which feature to look at first for sessions that run all day. Tomas told her to start with server-side compaction, the primary context management strategy for long-running conversations and agentic workflows that approach the limit.